A user may already be reading the start of Claude's answer when a safety classifier declines the request and ends the response. This timing is possible in apps that stream from the Claude API, since text is displayed as it arrives and the decline can follow it. Refusal handling in such an app has to cover that late case as well, which is known as a streaming refusal.